A university teaching assistant is preparing a workshop on AI agents and needs every student to get the same working environment. Some students already have their own Jupyter kernels and ask if they can keep using them.

The Claude Agent SDK recipes in Anthropic's claude-cookbooks repository are set up in three commands: clone the repository, move into the recipes' directory, and let uv build the environment.

```
git clone https://github.com/anthropics/claude-cookbooks.git
cd claude-cookbooks/claude_agent_sdk
uv sync
```

The uv environment gives one kernel, the Python runtime behind a notebook, that every notebook in the directory runs on, which makes it the simplest choice for a class. Students who prefer their own kernels have a partial option: notebooks whose first cell installs their own requirements also run on any other kernel. For the rest, the uv kernel is the one that covers them.